**What's the minimum configuration for putting uploaded files in an Amazon S3 bucket with self-hosted Claude Managed Agents?**

You need three settings, and sometimes a fourth:

1. `store.backend: postgres`, because the `s3` file store requires it.
2. `files.store.backend: s3`, which selects S3 for the contents of Files API files. The Files API is off when no backend is set.
3. `files.store.s3.bucket`, the name of the bucket.
4. `files.store.s3.region`, the bucket's AWS Region. It defaults to the value of `AWS_REGION`, and it's required when that variable isn't set.

Keep credentials out of the YAML settings file. The server reads them from environment variables, or from the identity that your cloud attaches to the host. Restart your servers after editing the file and check that they started.